Ingrid tried to have her approval script switch off permission checks partway through a Claude Code session in a throwaway container, and nothing changed.

Her `PermissionRequest` hook returned a `setMode` entry, which changes the permission mode, with `mode` set to `bypassPermissions`. That takes effect only if the session was launched with bypass mode already available, through one of these:

- `--dangerously-skip-permissions`
- `--permission-mode bypassPermissions`
- `--allow-dangerously-skip-permissions`
- `permissions.defaultMode: "bypassPermissions"` in user, `--settings`, or managed settings

Otherwise the update is a no-op. It is also a no-op when `permissions.disableBypassPermissionsMode` disables the mode, or when the session starts in restricted mode. Ingrid relaunches with `--allow-dangerously-skip-permissions`.

The hook can't make the choice permanent, because `bypassPermissions` is never persisted as `defaultMode`, regardless of the entry's `destination`.